`json.loads(text_block.text)` converts Claude's content moderation reply into a Python object, given a prompt that asked for only a JSON object. The `response` returned by `client.messages.create` in the Python SDK has a `content` collection of blocks, each with a `type`. Anthropic's moderation examples select the first block whose type is `"text"` and parse its `text` attribute.

```python
text_block = next(block for block in response.content if block.type == "text")
assessment = json.loads(text_block.text)
```

Fields such as `"violation"` or `"risk_level"` are then read from `assessment`.